Kwame is a hobbyist writing a Rust chatbot for his model-railway club, and he plans to share the repository with other members. His first instinct is to paste his Claude credential into the code as a constant.

The Rust version of the Model Context Protocol (MCP) tutorial "Build an MCP client" (docs version 2026-07-28) keeps the credential out of the code. The client needs an Anthropic API key, which Kwame gets from the Claude Console. He stores it in a `.env` file:

```bash
echo "ANTHROPIC_API_KEY=your-api-key-goes-here" > .env
```

Then he adds that file to `.gitignore`:

```bash
echo ".env" >> .gitignore
```

The client loads `.env` when the file exists, so `src/main.rs` never has to contain the key. The tutorial warns that `ANTHROPIC_API_KEY` must be kept secure.